# Design Note: Attributing Thread Activity to Workflow Runs

**Goal.** Our dashboard must report failed work inside Claude Managed Agents workflow runs (beta, header `managed-agents-2026-04-01`). A workflow run executes an agent-written program whose agents each work in a session thread that the server creates.

**Transport.** Run events don't trigger webhooks, so we can't build on them. We read the session's event stream, which is the primary thread's stream. Listing the session's events returns run events too, and we use that to rebuild history.

**Keys.** One stream carries two kinds of events that we must join:

| Key | Found on | Java | PHP | C# and Go |
| --- | --- | --- | --- | --- |
| `workflow_run_id` | Every `workflow_run.*` event | `workflowRunId` | `workflowRunID` | `WorkflowRunID` |
| `session_thread_id` | Status events from the run's threads | `sessionThreadId` | `sessionThreadID` | `SessionThreadID` |

Run IDs look like `wrun_…`. The value is null in a single situation, a `workflow_run.error` where no run was created, and we log those events outside the per-run tables.

**Join.** A thread belongs to a run when its `session.thread_created` event had that run's `workflow_run_id`. We record membership when that event arrives, then route later thread status events by `session_thread_id`. A session can have several runs open at once, so timing alone can't establish ownership.

**Why the join is needed.** A result of `{"type": "completed"}` tells us that the workflow finished running, with no verdict on whether the work passed. The run may have ended that way after work on a thread failed or a thread couldn't be created. The way to find failed work is to read the events of every thread in the run, and the membership table supplies that list. The dashboard therefore shows "finished" and "failed work found" as separate fields.